Account team confirmation is the gate between the first part of Enterprise Frontier Safeguards (EFS) setup and the rest of it on Claude Platform on AWS and Claude Models on Google Cloud (Anthropic managed). The Anthropic account team confirms that the organization can offer EFS to its customers, and the remaining setup steps begin after that. An admin's acceptance of the terms comes earlier and does not stand in for this confirmation.